Tool runners are not the only SDK component that respects `allow`, `ask` and `deny` on custom tool calls in Claude Managed Agents (beta). From TypeScript SDK 1.16.0, Go SDK 2.17.0 and Python SDK 2.16.0 onward, environment workers do so too. Older environment workers can run denied calls, so update to the latest SDK version before setting a policy on a custom tool. Even with a current worker, a call marked `ask` needs a `user.tool_confirmation` event from your application.